**Q: So if I've already set up a report once, I should be able to say "Run the Monday report" and skip the questions about metrics and dates, correct?**

A: Correct, that is how the report-builder skill in Anthropic's Small Business plugin is written. It tells Claude to always read `saved_reports.md` first, find the report the owner named, and run it. Replying by asking which metrics to include and what period to cover is listed as a failure. The skill's promise is "describe it once," and its gotchas file, a list of reporting mistakes to avoid, says that asking the same five questions every month breaks that promise and the owner stops using the skill.